When a company beats earnings, loses a manager or faces a competitor move, an analyst following an investment thesis needs a record of what it means. Such a record notes the date and the data point, judges whether a specific supporting pillar is strengthened, weakened or neutralized, picks an action from No change, Increase position, Trim or Exit, and resets conviction to High, Medium or Low. Those five fields make up each update log entry in thesis-tracker, a skill from Anthropic's anthropics/financial-services repository, whose outputs are staged for human sign-off and are not investment advice.